One IAM role calling the Claude API should be matched by its full ARN, such as `arn:aws:iam::123456789012:role/inference-worker`, which keeps the federation rule as narrow as the AWS workload permits. A wider pattern like `arn:aws:iam::123456789012:role/*` is justified only if several roles are intended to share a single Anthropic service account. Either value is placed in the Workload Identity Federation rule's `subject_prefix`.